Helen administers a nightly C# job that classifies library catalogue entries with Claude through Vertex AI. After an SDK update, her monitoring dashboard filled with timing entries for every model call. She finds them noisy for this job and wants them switched off.

Those entries are spans from OpenTelemetry tracing, which version 0.6.0 of the Anthropic C# SDK's Anthropic.Vertex package added natively on 2026-10-14. There are two ways to disable it. A developer can initialize the client with this setting:

```csharp
OpenTelemetry = false
```

Alternatively, the job's environment can carry this variable:

```
ANTHROPIC_OPEN_TELEMETRY=false
```

Either one disables the tracing. Since Helen controls the scheduler's environment and does not edit the job's code, the variable is the practical choice for her.